**Do artifacts survive when a Claude Enterprise chat expires?**

*Q: Chat hits the retention limit on Claude Enterprise. Does the artifact in it stay? What about chats inside projects?*

A: The artifact goes with the chat. When chats reach the end of their custom retention period on a Claude Enterprise plan, they are deleted along with any artifacts within them. Chats within projects are included in that deletion. For those, note that custom retention periods set for projects supersede the ones set for chats. Deletion is permanent and the data cannot be recovered, so copy out any artifact content you want to keep before the scheduled day.